**Grade band in the ELA reference of `k12-lesson-plan-creation`**

Grade band is what the `k12-lesson-plan-creation` skill, included with Claude for Teachers, calls "the primary structural branch" of an English language arts lesson. Claude is instructed to determine the band from the grade level and apply the matching structure before drafting. There are four bands:

- **K–2**: foundational literacy
- **3–5**: transitional comprehension
- **6–8**: literary and rhetorical analysis
- **9–12**: sophisticated analysis and argument